**Design note: how `claude mcp add --web` behaves when it can't verify something**

Claude Code's `claude mcp add --web` adds a remote MCP (Model Context Protocol) server to a claude.ai account as a connector. It needs a claude.ai login and v2.1.330 or later on Pro, Max, or Ultra, or v2.1.332 or later on Team or Enterprise. It consults claude.ai at several points, and the similar-looking failure messages have different outcomes. The default is that a message ends the command, and only certain messages let it continue.

*Directory lookup.* After `Claude Code couldn't check the claude.ai connector directory`, the command continues. Its link leads to the custom connector form even for a listed server, so the user verifies the name and address before adding.

*Address check on Team or Enterprise.* `Claude Code couldn't check this address` and `Claude Code didn't find that address` both stop the command. The user connects the connector at claude.ai/customize/connectors if it appears there. If not, an Owner adds it in **Organization settings > Connectors** and the user reruns the command. `claude.ai doesn't list` also stops it, until the organization has added the connector.

*Checks during the wait.* `Couldn't check with claude.ai` means retries are ongoing, except when the message starts with `Stopped waiting`. Persistent failure calls for a network check or `claude auth login`, followed by a rerun. `Claude Code can't read your claude.ai connectors, so it won't check again` leaves the command running without checks. Enter retries, and `claude auth login` plus a rerun is the fallback.

*Connection status.* `claude.ai didn't say whether` and `Claude Code can't tell if` end the command. The user confirms the connection at claude.ai/customize/connectors and runs `/reload-plugins`. The near-twin `Claude Code can't tell yet whether` continues, and the user presses Enter after finishing on claude.ai.